An agent whose primary model is Claude Sonnet 5 cannot receive added system context partway through a Claude Managed Agents session, since Sonnet support begins at Claude Sonnet 5.5. In the Opus family, it begins at Claude Opus 4.8 and includes later versions. Claude Haiku 5.5 qualifies, as do Claude Fable 5, 5.1 and 5.2 and Claude Mythos 5, 5.1 and 5.2. The feature gated by this model list is the `system.message` event.